"What do I actually type?" asked Dario, a gameplay programmer at a small studio. He had heard that the coding assistant in his terminal had a quicker setting, and he did not know how to switch it on.

In the Claude Code terminal, the command is:

```
/fast
```

It turns on fast mode, the alternative to standard speed. Anthropic's changelog entry of November 10, 2026 showed exactly this: a Claude Code terminal running Claude Fable 5.2 via Google Vertex AI, with `/fast` turning fast mode on.

Dario's studio reaches Claude through Google Cloud, so the conditions in that entry apply to him. He needs Claude Code 2.1.322 or later and one of the Global, US, or EU regions. Should Google Cloud refuse fast mode, Claude Code falls back to standard speed.